**Nervous question: if I click Delete on a storage destination in the Claude Console, does my Google Cloud bucket vanish too?**

No. A storage destination is the Claude Console's name for Anthropic's record of your bucket in customer-owned storage, part of Enterprise Frontier Safeguards (beta). Deleting it leaves the Google Cloud Storage bucket and Anthropic's grants in your project.

You can delete a destination that shows **Needs setup** or **Ready**. Find it under **Storage destinations**, open its row menu, and select **Delete**. Do this before any workspace uses the bucket, because once you save or create a workspace with the bucket selected, the storage destination can't be deleted.